**Listing and removing telemetry destinations in Rust**

Seeing which telemetry destinations an organization has takes a `GET /v1/organizations/telemetry_destinations`, which yields `Page<TelemetryDestination>`. Taking one away takes a `DELETE /v1/organizations/telemetry_destinations/{destination_id}`, which yields `DeletedTelemetryDestination`. With Anthropic's Rust SDK, both jobs start from `client.organization().telemetry_destinations()`. The first is `list` with `TelemetryDestinationListParams`, and the second is `delete` with `TelemetryDestinationDeleteParams`.

```rust
// params: TelemetryDestinationDeleteParams
client.organization().telemetry_destinations().delete(params).await
```